Loan processors at a mortgage company have heard that an AI system is arriving, and some fear for their jobs. The training manager has to plan the rollout and wonders whether she needs an entirely new playbook.

According to Anthropic's article "Building AI agents for financial services" (October 30, 2025), she can start with what exists: the organization already has change management processes for new systems and should apply them to AI agents. The article names three things that staff need to understand, which are how agents work, when to trust their recommendations and how to escalate concerns. It also advises framing the conversation around enhancement rather than replacement. In the article's view, the most successful implementations emphasize how AI enhances human capabilities rather than replacing them, which gives the manager the central theme for her sessions.